**Q: What direction does the connection go with MCP tunnels on Claude Platform? Do I need to open a port?**

It goes outward only, and you open no inbound port. MCP tunnels exist to connect Claude to MCP servers that sit inside your private network. The link is an outbound-only connection, so your network doesn't have to accept incoming connections for Claude to reach the server.

Suppose an MCP server for your build system is reachable only from within the company network. An MCP tunnel lets Claude connect to it while that server stays where it is and the inbound ports stay closed.